**Q: Does the corporate-legal entity report tell me which entities haven't had good standing checked lately?**

It does. The final section of the report from the entity-compliance skill in anthropics/claude-for-legal covers good standing and gives three things: the date good standing was last confirmed, how many entities out of the total have confirmed good standing, and a list of entities not confirmed in the last 12 months. You get it by running `/corporate-legal:entity-compliance --report`, and the section looks like this:

```
GOOD STANDING:
  Last confirmed: [date]
  Entities with confirmed good standing: [N] of [total]
  Entities not confirmed in last 12 months: [list]
```